**A message-pushing server connects but delivers nothing**

Amara maintains an internal server that forwards monitoring alerts into Claude Code sessions. After she updated it to a newer protocol version, the alerts stopped appearing.

Her server is a channel, an MCP (Model Context Protocol) server that pushes messages into a Claude Code session. On Claude Code's v2 MCP runtime outside compatibility mode (the mode that uses the earlier handshake for every server), a channel server that negotiates MCP protocol revision 2026-07-28 can't deliver channel messages. Claude Code therefore doesn't register it as a channel.

The fix is to keep the server on the earlier handshake by setting `MCP_PROTOCOL_NEGOTIATION` to `legacy`:

```bash
MCP_PROTOCOL_NEGOTIATION=legacy claude
```

The setting is not limited to the channel server. With `legacy` set, Claude Code also stops asking Amara's other MCP servers about revision 2026-07-28.